**Image digests for `tunnel-gateway` and `tunnel-client` in release 3.0.0**

`tunnel-gateway` (the proxy image) and `tunnel-client` (the tunnel client image) are the two images in MCP tunnel release 3.0.0 for Claude Enterprise. Each one has a published `sha256:` digest.

| Name | Version | Digest |
| --- | --- | --- |
| `tunnel-gateway` | `v1.0.0` | `sha256:c146ff0fe686494319ef97252d598165e0ae04f75ab0be15b1639bb4db176593` |
| `tunnel-client` | `v0.4.9` | `sha256:c2c8d7e0b49f5cd892d76e9912d87a7c543d929425637d7d2fa7a57d1444f94b` |

On Docker Compose, these are the values that identify the release in the deployment directory's `.env` file.